**Q: Can anyone on Claude Platform turn on MCP tunnels, or is there a waitlist? We also have a Claude Enterprise plan, so do the same instructions cover both?**

You have to ask for access first. MCP tunnels on Claude Platform are in research preview, and the request form is at https://claude.com/form/mcp-tunnels. Submit it before you plan a deployment, because the feature is available to try only by request.

As for your second question, the Claude Platform deployment instructions, such as the Docker Compose install of the tunnel stack, are written for Claude Platform. Claude Enterprise has separate documentation titled "MCP tunnels in Claude Enterprise", and that is the one to follow for the Enterprise side.